# Decision guide: how to get an API key onto devices that run Claude Desktop on 3P

An administrator of Claude Desktop on third-party (3P) can deliver an API key through managed configuration or have it saved in the in-app configuration window. The choice depends on what happens to user profiles.

A saved key that the app has encrypted sits in the `configLibrary/` files and is tied to the secure storage of the OS user account that saved it. The files alone can't be decrypted elsewhere. A key from managed configuration is never written to those files or encrypted by the app, so it can't become unreadable in that way.

**Do Windows profiles keep the user's DPAPI keys between sign-ins?** If they don't, use managed configuration, because a saved key would have to be entered at each sign-in. If a roaming profile carries the DPAPI keys, a saved key also decrypts on the other device.

**Are devices built from a disk image, profile template, or setup script?** Copying or restoring the application-data directory to another device or OS account leaves the secure storage behind. Each user then has to enter the key again in the configuration window and restart the app. The same repair follows a rebuilt Windows profile, a profile that roams without DPAPI keys, and an administrator's password reset on a local account.

**Do users know the key?** If not, deliver it through managed configuration or send them an exported **JSON config** file to import. If they type it in, keep it somewhere they can get it again.

**Does a tool touch `configLibrary/`?** Reading the key returns the encrypted value, which must not go into another device's files, a managed profile, or a bootstrap response. Writing an unencrypted key works, and the app encrypts it at the next launch where secure storage is available.